Step 5, "Load + validate", of the LOAD-CLAIMS.md guide in the fraud-detection skill of Anthropic's anthropics/healthcare repository has three parts. Claude first runs the converter, the `ingest.sql` or `ingest.js` file that maps the payer's raw claims into the canonical schema. Next it runs the validation script:

```
~/.claude/data/healthcare/fraud-detection/ingest/<payer>/validate.sql
```

Finally, Claude reports the counts and any validation failures.